**Q: I block sites by default in Claude Desktop's built-in browser. Must every allowed site also be in the egress list before Claude can open it?**

No. From Claude Desktop v20.12914.0 (2026-12-31), with `builtinBrowserDefaultDomainPolicy` set to `block`, sites in `builtinBrowserAllowedDomains` opened for Claude even if `allowedEgressHosts` left them out.

A limit remains on what those pages load. Where `allowedEgressHosts` lists hosts, the pages load pictures, files, and frames only from addresses that you allow, and this also holds when a user opens them. An allowed site can therefore open with some content missing.

In the Enterprise Admin Console, the allowed and blocked sites come from the site permissions that Claude in Chrome uses too.